A person keeping track of their Claude usage limit should include activity launched from the Android home screen. Tapping the spark icon for a new conversation, photographing something for analysis, and dictating by voice all draw on that limit, with no button exempt. These three entry points belong to the Claude Android widget, which works on Android 8.0 Oreo and newer versions.